`Remote Control requires claude.ai subscription auth.` appears in Claude Code when you're signed in but an API key or token is in use. The message goes on to name the credential, for example `ANTHROPIC_API_KEY is set, so this session is using API-key auth`, and it names `ANTHROPIC_AUTH_TOKEN` or an `apiKeyHelper` setting the same way. Run `claude auth login`, then remove the named credential. A variable has to be removed wherever it's set, in your shell environment or a settings file's `env` block, and `apiKeyHelper` is removed as a setting. Restart Claude Code afterward.